The developer of a beekeeping advice app expected a retry after a refusal to be cheap from top to bottom. The cached hive manual did get cheaper, but the user's new question and a half-written answer that the app sent back cost the same as always.

That is how fallback credit, in beta on Claude Platform with the header `fallback-credit-2026-07-01`, is priced. When a retry redeems the refusal's credit token, only one group of tokens is discounted: those that the refused request read from its cache. They are billed at the cache read price of the fallback model (the model that handles the retry) instead of its write price, and the read price differs by model. Everything else follows the usual model prices. A partial response included in the retry counts as normal input.